Adding a page to a tinydot site and changing one that is already there are separate jobs in Claude's Tinydot marketplace plugin, each with its own slash command. An existing page is edited with `/edit`. When the page is new and has to be created, the command to use is `/draft`.